Nadia, an admin at a game studio, wants to trial warehouse questions with just the live-operations team before telling anyone else. Her plan is to save the Snowflake setup today and decide tomorrow which channels get it, assuming that it stays off until she switches it on somewhere.

Claude Tag works the other way around. The first credential added for a service such as Snowflake from the **Claude's connectors** tab is on in every workspace and channel as soon as it is saved. Clicking **Connect** would let Claude run Snowflake queries everywhere at once, not only for her pilot group.

To give the connector narrower reach, Nadia should check Claude Tag's guidance on where a new connector applies before she saves it under **Organization settings > Claude Tag > Claude's connectors**.